**Claude Desktop before v5.11492.0: lost sign-in behind a proxy**

Before Claude Desktop v5.11492.0, the Code tab could lose its saved sign-in. This happened when a company proxy or gateway answered the tab's background renewal of that sign-in with a JSON error. Anyone on an older version who sees the `Sign in again to continue` card again within three weeks for local, WSL, or SSH sessions, with the same account and organization on the same computer, should update the app.